**Planning meeting minutes: ordering the thinking-loss backlog**

*Product:* a travel-booking assistant on the Claude API with Claude Haiku 5.5, a preserved-thinking model. Any change to the system prompt, tools or messages ahead of a `thinking` block invalidates that block. All figures are illustrative.

**Item 1: ranking.** The team replayed 40 conversations through the probe, whose per-conversation summary gives the first-break diagnosis pattern and `distinct_dropped_blocks`. Summing that count over the conversations sharing a pattern gives turns of reasoning lost:

| Cause | Conversations | Typical first break | Sum of `distinct_dropped_blocks` |
|---|---|---|---|
| Date re-rendered into `system` | 28 | turn 2 | 410 |
| Lossy round trip through app message types | 8 | turn 6 | 95 |
| Old tool results trimmed | 4 | turn 30 | 22 |

Work proceeds from the top row down. It was noted that early breaks cost more blocks than late ones, which is why a cause hitting every conversation at turn 2 precedes one hitting a tenth of them at turn 30.

**Item 2: treatment.** Each edit was classed by intent. The lossy round trip is accidental, so the edit gets removed. The date is deliberate, because the assistant needs it; it will be re-expressed in append-only form, the kind of shape Anthropic's own agent products use. The trimming is also deliberate and is handled the same way.

**Item 3: packaging.** A proposal to ship all three repairs in one branch was declined. Each cause gets a diff of its own, measured and then kept or reverted, so a rollback stays clean and any gain traces to one change.